A systems administrator runs a widely respected open-source daemon that experts have reviewed for years. His manager asks him to check it for unneeded exposed code, and he thinks the exercise will come up empty given the project's record.

The Default Attack Surface Reduction stage in Anthropic's Claude Security plugin for Claude Code starts from the opposite expectation. It states that heavily audited, high-quality codebases still ship default-reachable code that nothing in a default install uses. Default-reachable code is code an attacker can get to under the shipped configuration.

For that reason the stage tells Claude to assume that the target contains such code too, regardless of its reputation. The daemon's audit history would not exempt it: Claude is still told to look for code that is reachable by default but unused by default functionality.